**The `slack_channel_deleted` object**

`slack_channel_deleted` is the `type` of the object that Remove Slack Channel returns on success. That endpoint is part of the Claude Tag API, in beta for Claude Enterprise organizations only. Alongside `type`, the object has `slack_channel_id` and `id`, and both hold the `slch_` ID of the removed Slack channel.

```json
{
  "type": "slack_channel_deleted",
  "slack_channel_id": "slch_011CZkZmRt4vNq8sHbYw2KdX",
  "id": "slch_011CZkZmRt4vNq8sHbYw2KdX"
}
```